**One key for workspace-pinned Terraform and organization resources**

Pinning a workspace doesn't have to rule out organization resources in the Anthropic Terraform provider. There is a credential that, with `workspace_id` set in the provider block, can also manage organization resources, limited to those that accept it. Leave `workspace_id` out, and the provider handles the very same credential as organization-level. The credential in question is a personal key or service account key scoped to the organization.